**Which model performs risk detection reviews?**

*Self-hosted Claude Managed Agents, risk detection. What model does the reviewing? Need it for a cost estimate.*

Claude Haiku 5.5. Risk detection runs checks that review agent sessions, and each review calls that model, so its rates are the ones to base your estimate on. For the Claude API, those rates are listed on the Model pricing page.

Keep in mind who charges you: the Claude Haiku 5.5 calls travel through your server's inference provider, and that provider bills you for them. Once a check has finished, an administrator can compare your estimate with the real figure, because the **Risk detection** page shows what the last completed check cost.